Dictation in Claude for iOS and Claude for Android produces text on both sides of the exchange. The prompt that a user speaks appears automatically as text in the chat window, and Claude's response comes back in text format as well. Dictation therefore changes how the prompt is entered but does not make Claude speak its reply; spoken replies belong to voice mode, a separate feature.